**`--strict-mcp-config` and agent definitions**

Claude Code 2.1.153 (May 28, 2026) changed how the `--strict-mcp-config` flag treated subagents and their MCP (Model Context Protocol) servers. The flag no longer stripped inline `mcpServers` from agent definitions that were passed explicitly, whether through the `--agents` flag or the SDK's `agents` option. The same release made subagent MCP servers that were blocked surface a visible warning.